**Restarting a broken chain of session replies**

A message that Claude sends because of a prompt you typed opens a fresh chain of replies between Claude Code sessions. That makes a manual prompt the remedy when sessions have been answering each other for a long time and the recipient's inbox discards the latest message. Enter the next instruction in one of the sessions yourself whenever the drop report ends with the reason `a relay loop between sessions was cut`.